A supervising attorney runs the housing side of a student clinic. He wants students asked the right opening questions for his practice area, and he wants a say in whether the software helps them directly or pushes them to learn the work.

The `build-guide` skill in the Legal Clinic plugin for Claude is meant for this job. It helps a clinic supervisor author a practice-area guide, and that guide configures how the plugin's student-facing skills behave. The settings it covers include intake questions, review gates and cross-plugin checks. It also covers what the plugin's listing calls "pedagogy posture," which has three options: assist, guide or teach. By writing the guide with `build-guide`, the attorney sets the intake questions for his area and chooses the posture that the students will meet.